**Handing one job to a specialist**

Priya maintains a billing service. She wants one part of her work, reviewing database queries, handled by a helper with its own instructions and a narrow set of abilities. So far she has pasted the same long briefing into the chat each time.

A Claude Code subagent fits this need. It is a specialized AI assistant that runs in its own context window, with a custom system prompt (the instructions it reads first) and specific tool access. Priya's permission rules, the settings entries that allow, ask about, or deny tool calls, apply to it as well. The subagent works on the task delegated to it and returns a summary to the main conversation.

Priya can create a custom subagent for query reviews. Claude Code also ships with built-in subagents, including Explore, Plan, and general-purpose.